**Decision guide: choosing inputs and outputs for audit prep with Claude**

Two questions shape an audit-prep task in Claude Cowork: where the evidence lives, and what you need to have in hand at the end.

**Where is the evidence?**

- *In a folder on your computer.* Download Claude Desktop, start a new task, and give Claude access to that folder. Claude works with local files directly and can read the PDFs, Word docs, spreadsheets, and scans inside.
- *In separate files you want to pick yourself.* Add them to the task individually with the + button in the Claude desktop app.
- *In a web-based tool such as Jira or ServiceNow.* Use Claude in Chrome, which lets Claude read the tool directly from the browser. This suits change management or incident response records kept as tickets. With Jira open, you could ask Claude to pull the last 6 months of change requests and write a summary document showing that you follow your change management procedure.

**What do you need to produce?**

- *Something to give the auditors.* Ask for a control matrix, which maps each SOC 2 control to the documents that support it. Claude in the desktop app can save it to your folder as an Excel file, so there is no copying from the conversation. Useful columns are control ID, description, evidence documents, and coverage status.
- *Something for your own use during the walkthrough.* Ask Claude to read the policies folder and write a one-page reference. Each entry can give the policy's coverage, its last updated date, and the 2-3 key requirements you should be able to explain when auditors ask.